Two AWS routes to Claude agree on which models accept a reasoning token budget over the Messages API. Each marks the budget deprecated for Claude Sonnet 4.6 and Claude Opus 4.6 and available for Claude Haiku 4.5 and Claude Opus 4.5. One route is Amazon Bedrock (bedrock-runtime), and the other is Claude Platform on AWS. A third, Amazon Bedrock without bedrock-runtime, differs by listing Claude Haiku 4.5 alone. The legacy feature being compared is extended thinking, configured with `budget_tokens`.